A sales analytics app asks Claude to crunch a dataset and write out a summary file. The reply says the file was produced, yet the developer cannot see how to get it onto his server so that customers can open it.

Files that the code execution tool creates are fetched through the Files API. Each generated file has an identifier, its `file_id`, which appears in the `bash_code_execution_tool_result` content block of the Messages response that created the file. He reads the ID from that block and passes it to the download call. With the Python SDK:

```python
file_content = client.files.download(file_id)

file_content.write_to_file("downloaded_file.txt")
```

The first line retrieves the content, and `write_to_file` saves it to a local path. Files created by skills can be downloaded too, while files he uploaded himself cannot.